An Admin API key cannot set `inference_data_privacy` on `anthropic_beta_workspace` in the Anthropic Terraform provider. That setting, which attaches an `anthropic_beta_external_storage` bucket to a workspace, needs a different credential: an API key that belongs to a user, an API key that belongs to a service account, or an OAuth token.